# How to Verify an Inference Hooks Signature in Python

Anthropic signs the requests it sends to an Inference hooks AI security server (Claude Enterprise only) according to the Standard Webhooks specification. Three headers carry the signature: `webhook-id`, `webhook-timestamp` and `webhook-signature`. Python's standard library is enough to check them, and the Standard Webhooks project also publishes libraries for most languages.

1. Lowercase the header names. Anthropic sends them in lowercase, but proxies may re-case them.
2. Reject a timestamp, given in Unix seconds, that is more than 5 minutes from your clock in either direction.
3. Decode the secret after its `whsec_` prefix with standard base64.
4. Compute HMAC-SHA256 over `{webhook-id}.{webhook-timestamp}.{raw body bytes}`.
5. Accept if any space-separated `v1,<base64>` value matches under a constant-time comparison.

```python
import base64
import hashlib
import hmac
import time

TOLERANCE_SECONDS = 300


def verify(secret: str, headers: dict[str, str], body: bytes) -> bool:
    lowercased = {name.lower(): value for name, value in headers.items()}
    try:
        message_id = lowercased["webhook-id"]
        timestamp = lowercased["webhook-timestamp"]
        signatures = lowercased["webhook-signature"]
    except KeyError:
        return False

    try:
        signed_at = int(timestamp)
    except ValueError:
        return False
    if abs(time.time() - signed_at) > TOLERANCE_SECONDS:
        return False

    try:
        key = base64.b64decode(secret.removeprefix("whsec_"), validate=True)
    except ValueError:
        return False
    if not key:
        return False

    payload = f"{message_id}.{timestamp}.".encode() + body
    expected = b"v1," + base64.b64encode(
        hmac.new(key, payload, hashlib.sha256).digest()
    )
    return any(
        hmac.compare_digest(expected, candidate.encode())
        for candidate in signatures.split()
    )
```

The function returns False for missing headers, an unparseable or stale timestamp, an undecodable secret, or an empty key, which would let anyone forge a signature. It compares bytes because `compare_digest` raises on `str` values with non-ASCII input.